Should a knitting-pattern resizer run on a spare server in the closet? Its creator has never built an agent before, owns the hardware already, and can't tell whether using it would help.

Claude Managed Agents (beta) reduces the choice to one test: must the agent's tools run on infrastructure you control? A yes points to a self-hosted sandbox, in which you operate the machines and a worker program that carries out the tool calls. Any other answer points to the cloud environment, the default, where Anthropic runs an isolated container for each session and you host nothing.

Recalculating stitch counts doesn't depend on a particular machine, so the resizer belongs in a cloud environment. The same advice covers anyone who is new to Managed Agents or undecided, and the quickstart uses a cloud environment as well.